**We edited IAM yesterday and today's check passed. Safe to close the ticket?**

*Our infra team changed some roles around the customer-owned bucket we use with Enterprise Frontier Safeguards. Anthropic's daily check came back fine, so I assume nothing broke.*

That assumption goes further than the check does. With Enterprise Frontier Safeguards (EFS, currently in beta), Anthropic checks once a day each customer-owned bucket that a workspace uses or that shows as **Draining**. That check can pass while the bucket's IAM roles for Transcripts and Safety Cases are failing.

So a pass doesn't rule out damage to those particular roles. Before closing the ticket, confirm separately that yesterday's edit left the Transcripts and Safety Cases roles intact.